**Comparison: What Four Fund Admin Skills Trace Their Results To**

Several skills in the Fund Admin plugin for Claude connect a reported figure to the records beneath it. The table compares four of them by starting point, reference point and result. GL stands for general ledger, LP for limited partner, NAV for net asset value and P&L for profit and loss.

| Skill | Starts from | Goes back to | Produces |
|---|---|---|---|
| `break-trace` | A reconciliation break row | The originating entry on each side | A statement of what differs and why |
| `nav-tieout` | An LP statement | The fund's NAV pack | Flags on lines that don't agree |
| `roll-forward` | A balance-sheet account | The GL, for each component | A roll-forward schedule |
| `variance-commentary` | P&L and balance-sheet lines over threshold | Underlying activity | Flux commentary with the driver explained |

Their methods differ. The `break-trace` skill follows the audit trail until the break is root-caused to its source transaction or posting. By contrast, `nav-tieout` works by recomputation: it rebuilds the LP's capital account from the NAV components. A schedule from `roll-forward` rests on an equation, in which beginning balance plus activity less reversals equals ending balance. Flux commentary from `variance-commentary` explains movement and relies on two comparisons for every line over threshold, current versus prior period and current versus budget.

Timing separates them as well. The `nav-tieout` skill is meant for use before LP statements are distributed. The `roll-forward` skill is used for month-end close packages, and `variance-commentary` is likewise used for month-end close.